`next_page` is the opaque pagination cursor in responses from the Claude API's legacy Messages usage report, `GET /v1/organizations/usage_report/messages`. It accompanies the boolean `has_more`, which indicates whether more results exist, and it is `null` when `has_more` is false. To fetch the following page, send the cursor as the `page` query parameter in the next request.

```bash
curl -G https://api.anthropic.com/v1/organizations/usage_report/messages \
    -H 'anthropic-version: 2026-10-21' \
    -H "Authorization: Bearer $ANTHROPIC_API_KEY" \
    -d 'starting_at=2024-10-30T23:58:27.427722Z' \
    -d 'page=page_MjAyNS0wNS0xNFQwMDowMDowMFo='
```